**The plugin-settings implementation workflow**

The plugin-settings skill (plugin-dev toolkit, anthropics/claude-plugins-official) lists seven steps for adding settings to a Claude Code plugin:

1. Design the settings schema: fields, types and defaults.
2. Create a template file in the plugin documentation.
3. Add a gitignore entry for `.claude/*.local.md`.
4. Implement settings parsing in hooks or commands.
5. Use the quick-exit pattern, checking that the file exists and checking the `enabled` field.
6. Document the settings in the plugin README with a template.
7. Remind users that changes require a Claude Code restart.